Two different events in the Model Context Protocol (MCP) project are described with the same word. In one, a specification revision is superseded by a later revision, as the versioning guide defines. In the other, a SEP's status advances according to the SEP guidelines. Both are called "Final". SEP-2596, created on 2026-04-17, flags the overlap and uses the phrases "Final revision" and "the SEP reaches Final" wherever context would leave the meaning unclear.